**Q: I'm new to improving a Claude app against an eval. What exactly should I run first, so I have something to compare my changes with? Can I just use a few cases?**

Run a baseline, and use every case. In eval hill-climbing (repeated rounds of changing the app and re-scoring it on a fixed eval), the baseline is a run of the unmodified app across the full eval set, which covers both the train cases and the held-out test cases. Use the rep count you chose, meaning the number of times each prompt is repeated. Record the outcome in two places: the `baseline/` directory and the `_state.json` file that tracks the hill-climbing state.